A contracts manager with no law license helps her company's legal team and asks whether she will be blocked from getting a draft of a brief.

Her role will not stop her at the drafting stage. In the brief-section-drafter skill, part of the litigation-legal plugin in Anthropic's claude-for-legal repository, the non-lawyer gate applies to filing, which the skill calls the consequential act. It runs at the filing step regardless of who triggers it. Before the brief is filed, the skill tells Claude to read `## Who's using this` in this file:

```
~/.claude/plugins/config/claude-for-legal/litigation-legal/CLAUDE.md
```

If the Role there is Non-lawyer, Claude asks, "Have you reviewed this with an attorney?" It does not treat the draft as filing-ready without an explicit yes. In the skill's words, "Drafting itself does not require the gate — filing does."